**The demos directory of claude-code-playground**

The repository anthropics/claude-code-playground on GitHub is a collection of Claude Code setups, skills and demos shared by Anthropic's DevRel team. The team describes it as a playground of things it found useful or fun, and states that it is not an official Anthropic product. One part of it, the `demos` directory, is organized by a simple rule: one folder per demo.

All of those folders share a common structure, set by a template file, `_template/README.md`. A write-up that follows the template includes three things in particular:

- the model used, which is limited to publicly available models;
- the prompts;
- what did not work.

This structure matches the purpose of the directory. Its README labels the contents "art-of-the-possible" demos and defines them as "the result plus the story of how it was made." The stated aim is to show what Claude did and how the DevRel team prompted it, so a demo documents the process, including its failures, alongside the outcome.

The same README also says what the demos are not. They are not starter templates meant for forking; for those, it links to a separate repository, anthropics/claude-quickstarts.

Conditions that cover the whole playground apply to the demos as well. Entries are provided as-is, without support and without a guarantee that they still work. The DevRel team maintains the repository and is not yet accepting outside contributions, so issues and pull requests from outside Anthropic may be closed without review.